**Q: I've run big parallel jobs in Claude Code for a while and always planned around a cap of 20 subagents at a time. That's still the default, isn't it?**

No, 20 was the old default. Claude Code 2.1.349 raised the default limit on subagents running at once in a session from 20 to 64. Machines with little memory get a lower figure: with 4 GB of memory or less, the default is 32. If neither number suits your job, choose another limit with this environment variable:

```
CLAUDE_CODE_MAX_CONCURRENT_SUBAGENTS
```

The limit counts subagents running at the same time within one session.